**Who tracks the tokens left: the client or the server?**

For a loop that resends its full, uncompacted history, the server does. It injects a marker with the remaining tokens into every request, and that marker never matches from one request to another. A supported model such as Claude Opus 5.6 paces itself against it without client help. Editing the number from the client would invalidate cached prefixes containing it, so the cache-preserving approach is to choose `task_budget` on the first Messages API request and stop touching it. The feature is in beta under `task-budgets-2026-03-13`.